**Q: I uninstalled Claude Code, but typing `claude` in my terminal still starts it. What did I miss?**

There are two likely causes. You may have a second installation of Claude Code on the machine, or a shell alias may be left over from an older installer. Look for a conflicting installation or alias and remove it.

Claude Code is uninstalled by following the steps for the method that was used to install it. The native installation, Homebrew, WinGet, apt, dnf, apk, and npm each have their own removal commands. For example, if you installed once with npm and again with the native installer, running `npm uninstall -g @anthropic-ai/claude-code` removes the npm package, and the native binary and version files still need their own removal.